**How do I put a new domain on a Claude Tag bundle with the Go SDK?**

*Hi all! I've been poking around the organization APIs in anthropic-sdk-go and I have my bundle's ID ready. I'd like to create a domain on it, but I'm not sure which method does that or what comes back.*

The method is `client.Beta.Organization.ClaudeTag.Bundles.Domains.New`, part of the Anthropic Go SDK's beta API. Give it your context, the `bundleID` string and an `anthropic.BetaOrganizationClaudeTagBundleDomainNewParams` value:

```go
// params is an anthropic.BetaOrganizationClaudeTagBundleDomainNewParams
domain, err := client.Beta.Organization.ClaudeTag.Bundles.Domains.New(ctx, bundleID, params)
```

The SDK turns that into POST `/v1/organizations/claude_tag/bundles/{bundle_id}/domains`. What comes back is a `*anthropic.BetaClaudeTagBundleDomain`, along with the usual `error`.